A protocol sometimes has to sort its data into two groups, the items collected on case report forms and the items collected elsewhere. That statement is called for when a trial uses its case report forms (CRFs) as source documents, the records that hold original trial data. The practice is acceptable according to the NIH/FDA clinical trial protocol template in Anthropic's anthropics/healthcare repository, which places both the allowance and the requested statement under "Data Collection and Management Responsibilities" (10.1.9.1).